**Q: What's the Claude API feature that forces output to match my schema, and is it a guarantee on every model?**

The feature is structured outputs. You put a JSON schema, which lists the fields and their value types, in the request's `output_config` parameter, and Claude's reply follows it.

It isn't a guarantee everywhere. With Claude Opus 5 (`claude-opus-5`), a finished reply follows the schema. "Finished" matters, because a reply can stop before the JSON is complete. On models later than Claude 5.5, the reply might not follow the schema. The response's `stop_reason` field, which says why Claude stopped, catches both problems: `max_tokens` means the reply hit your limit, `schema_enforcement_failed` means it didn't follow the schema, and `end_turn` means the JSON is ready to use.